A newly assigned engineering manager asks three things in a week: which database was chosen, what the company knows about a competitor, and where the onboarding checklist is. She wants answers, not pages of hits.

The `search` skill in Anthropic's enterprise-search plugin has Claude present a synthesized answer instead of a raw list of results, in one of three formats. Factual or decision queries, like her first, get a direct answer plus a "Sources" list. Exploratory queries ("what do we know about X"), like her second, get a synthesized summary, per-source counts under "Found across", and "Key sources". "Find" queries, like her third, get the item with a direct reference and related items:

```
[The thing they're looking for, with direct reference]

Also found:
- [Related items from other sources]
```